Daniel maintains an admin tool for a consultancy. It crashes on one row of the organization's Claude spending caps because there is no number to format. His quick patch prints "Unlimited" for that row, and a colleague asks whether that label is true.

It may not be. In the response of the Claude API's List Spend Limits endpoint, `GET /v1/organizations/spend_limits`, the `amount` field is a string or null. A `null` value means that no numeric cap is configured at that scope, the scope being what this particular limit applies to. It does not settle whether spending is limited; the effective report shows whether a limit applies.

A more accurate label is "No cap set at this scope", with a pointer to the effective report. List Spend Limits is a beta endpoint, so his requests send `spend-limit-reads-2026-09-26` in the `anthropic-beta` header.